When you want Claude to check your work ahead of a commit in Claude Desktop's Code tab, you can request a review from the prompt box and read the findings in the conversation after it finishes. Acting on them is possible in any session: write a message in the prompt box that asks Claude to fix the findings. The command that starts the review is `/code-review`.